**Reporting agent on Claude Managed Agents. Want house formatting rules in its memory on day one. Python call?**

Seed the memory store before any session runs. Seeding is optional and simply means creating memories, the individual text files in a store, from your own code:

```python
client.beta.memory_stores.memories.create(
    store.id,
    path="/formatting_standards.md",
    content="All reports use GAAP formatting. Dates are ISO-8601...",
)
```

The store ID is the first positional argument, and the memory is created at `path`. If that path is already taken, the call returns `409`. Memory stores are in public beta, and the SDK sets the `agent-memory-2026-07-22` header on these calls automatically. Attach the store at session creation so the agent can read the file, and keep credentials, API keys and tokens out of seeded content.